Joanna runs a small law practice and advises three startups on their releases. In one afternoon she starts work for a new client, returns to an ongoing engagement and wraps up a finished one.

The Product Legal plugin, listed in the Claude marketplace, includes matter-workspace for this kind of practice. The skill manages matter workspaces, and the listing says to use it when working across multiple clients or matters in private practice. It offers five operations: new, list, switch, close, and detach, where detach refers to the practice level.

Her afternoon maps onto those operations. Joanna would use new to create a workspace for the incoming client and list to see the workspaces she has. She would use switch to move to the ongoing engagement and close for the finished one. To work at the practice level, she would use detach.